**Odd pattern: our `claude -p` jobs die with `Not logged in` right when someone signs in again to the same claude.ai account and organization. Coincidence?**

That pattern matches how older Claude Code versions behaved. Before v2.1.318, Claude Code removed the stored login during such a repeat sign-in, before saving the new one. `claude -p` jobs could then exit with:

```text
Not logged in · Please run /login
```

The fix is to update Claude Code where that sign-in runs. Find the installation the person uses to sign in again to that claude.ai account and organization, and bring it to v2.1.318 or later.